Several billing additions landed together in Anthropic's Python SDK (anthropic-sdk-python) on 2026-11-17. Refusals tied to linked billing received error codes, messages gained the code `contract_spend_limit_reached`, and `user_profile_billing_not_authorized` was introduced as well. Release 2.10.0 also brought beta support, rather than general availability, for a request parameter named `billing_policy`.